# Four drafting choices compared against the single-agent-loop-kit tool spec

The tool spec template in Anthropic's single-agent-loop-kit (`skill/templates/tool_spec.md`) takes a position on several design choices that come up when a tool is written for an agent. The kit helps teams move from a router or orchestrator with specialist subagents toward one agent loop, and it is published as a reference implementation that is not maintained.

| Choice | A draft that departs from the template | What the template asks for |
| --- | --- | --- |
| Scope | A separate tool for each API | One tool for each thing the user wants done |
| Example ids | A real id in the description or inputs | A description of the id's format |
| Output | A summary | The raw data the agent needs |
| Changes | A tool that changes something and runs without approval | That tool placed behind the harness's approval step |

On scope, the unit is the user's goal. When reaching that goal takes more than one API call, the calls belong to the same tool, and the field "APIs it wraps" lists them in call order.

The rule on ids comes with a stated risk: an agent that sees a real id in a tool's description or inputs can repeat it to a user. Describing the format tells the agent what a valid value looks like without handing it one to quote.

For output, the template's line is short: "the raw data the agent needs, not a summary."

The fourth choice is settled by a yes-or-no field labeled "Changes something?" A yes sends the tool behind the approval step of the harness, the code that runs the agent loop.